**How one day of Messages API usage is delimited**

The span from `2025-08-01T00:00:00Z` to `2025-08-02T00:00:00Z` covers one day, from one UTC midnight to the next. In the Claude API's legacy usage report, the first timestamp appears as `starting_at` (inclusive), the second as `ending_at` (exclusive), and the usage within the span sits in an array called `results`, which is empty when there was no usage. Such an object is a time bucket, and Get Messages Usage Report (`GET /v1/organizations/usage_report/messages`) lists buckets in `data`. Anthropic recommends `GET /v1/organizations/analytics/usage` for new integrations.